An image that needs a new size or a conversion, a Smart Crop that has to be found and applied, or a version of an asset made for a particular social or marketing channel can each be requested through Claude. These tasks appear in the Claude marketplace listing for the Adobe Experience Manager plugin, which states that it searches for assets and generates renditions (derived versions) of assets in Adobe Experience Manager.